**Q: I suspect that our `steward:` block is malformed, but PR Steward left no error on the bot's pull request I'm looking at. No error means it's fine, doesn't it?**

No, a quiet pull request doesn't clear the block. When Claude Code's PR Steward can't read the `steward:` block in the repository's `.claude/skills/steward/SKILL.md` file, its comment about the problem may be on another pull request from a bot. Look through the repository's other bot pull requests for it.

The remedy is to fix the block. It matters because, on github.com, that block is where you list the bots from other services whose pull requests PR Steward works on. An unreadable block is a cause of PR Steward not starting even when the bot's name is in it.